Editors at a film studio enter their passwords, the browser accepts them, and the shot-tracking tool still never connects to Claude. The developer has reset several accounts with no effect.

With a Claude Enterprise MCP tunnel connector, the usual cause is a token endpoint that Claude can't reach. The fix sends the OAuth token exchange through the tunnel:

1. Route the authorization server through the tunnel.
2. With an Owner (Owner or Primary Owner), set the Tunnel OAuth configuration so that **Token endpoint**, and any **Registration endpoint**, use the route's tunnel hostname.
3. During a sign-in, confirm in the proxy's log that the token request arrives and the authorization server answers it.

The editors have to connect again after these steps. If the tunnel is from the research preview, the instructions apply only on release 3.0.0 or later.